A graduate student writing a Python script to summarize reading material has a file named `earth.pdf` on her laptop. She is used to opening text files with a plain `open()` call and is unsure how to load this one before handing it to Claude on Amazon Bedrock.

The first step in sending a PDF to Claude on Amazon Bedrock is reading the file as binary data. In Python, that means opening it with the mode `"rb"` and calling `read()`:

```python
with open("./earth.pdf", "rb") as f:
    file_bytes = f.read()
```

The variable `file_bytes` now holds the PDF's raw bytes. They go into the `source` field of a `document` object, the message block that carries a PDF to Claude:

```python
{"document": {"format": "pdf", "name": "earth", "source": {"bytes": file_bytes}}}
```